**Sending your video versus receiving someone else's (Zoom Video SDK for Linux)**

Getting a remote participant's video in the Zoom Video SDK for Linux requires subscribing to that participant's `GetVideoPipe()`, according to the Zoom plugin's video-sdk skill. The local camera is handled elsewhere: cameras are listed with `getCameraList()`, picked with `selectCamera(deviceID)`, switched on and off with `startVideo()` and `stopVideo()`, and rotated by passing 0, 90, 180 or 270 to `rotateMyVideo()`. Those local calls belong to `IZoomVideoSDKVideoHelper`.

```cpp
IVideoSDKVector<IZoomVideoSDKCameraDevice*>* cameras = video->getCameraList();
video->selectCamera(deviceID);
```